`docs:write:import` is the scope that the Zoom plugin's "Create a Zoom Doc" example lists under "Required Scope". It is the only scope named there, and it applies to creating a Zoom Doc through `zoom-docs-mcp`, the dedicated Zoom Docs MCP server. The example belongs to the zoom-mcp skill of the partner-built Zoom plugin in Anthropic's knowledge-work-plugins GitHub repository.

```text
docs:write:import
```